"Client-side MCP helpers" is the name for a set of Anthropic SDK functions that translate between two type systems: those of the Model Context Protocol (MCP) and those of the Claude API. They apply when your code manages the MCP client connection, as it does with local stdio servers, MCP prompts or MCP resources. You use them next to an MCP SDK for your language, such as the TypeScript MCP SDK, and they eliminate manual conversion code.